A tunnel deployed with Helm in two clusters needs your own new certificate authority (CA) loaded twice, once per cluster. For a Claude Enterprise MCP tunnel where you supplied the CA and key, change to the folder containing the new `ca.crt` and `ca.key` and create a Secret under an unused name (swap `mcp-tunnel` for your install's name if needed):

```bash
kubectl -n mcp-tunnel create secret generic <new-name> \
  --from-file=ca.crt --from-file=ca.key
```

To point the install at it, first write down the current Secret name, then enter the new name in the Helm value `certificates.caSecret`.